**Purchase approval in Claude Duet**

Claude Duet, a research preview for Pro and Max plans in the US, is designed to ask the user before every purchase. When it pays through Link, Stripe's digital wallet, it is also designed not to submit the payment until the user approves the maximum amount. That approval happens in the Link app, and without it Claude Duet can't pay with Link. A US payment method is required.